Ingrid, a game developer, wonders whether shell commands from a coding agent can be screened for safety without her defining a separate tool for every action.

Claude Code's auto-mode is one approach. It was in research mode when Anthropic published its article on agent harness design on April 2, 2026. Auto-mode provides a security boundary around the bash tool by having a second Claude read the command string and judge whether it is safe.

The article attached conditions. It said the pattern can limit the need for dedicated tools (action-specific tools with typed arguments), but should only be used for tasks where users trust the general direction. Dedicated tools can still earn their place for certain high-stakes actions. The article offered auto-mode as an example of why the decision to promote actions to tools should be continually re-evaluated.